**Q: I found code.claude.com/docs/en/zero-data-retention, which lists disabled features. We use Claude Code with pay-as-you-go API keys under our API ZDR agreement. Is that page describing our setup?**

It isn't. The Claude Code ZDR documentation at https://code.claude.com/docs/en/zero-data-retention is written for Claude Enterprise organizations only. It gives the details of ZDR (zero data retention) for Claude Code on Claude Enterprise, including the disabled features and the way to request enablement.

Your setup falls under a separate offering, the Legacy ZDR arrangement for the Claude API, which covers Claude Code used with pay-as-you-go API keys from a Commercial organization that has the arrangement. The page you found does not describe Legacy ZDR. For that, use the API and data retention page at https://platform.claude.com/docs/en/manage-claude/api-and-data-retention.